**Quick wins before I demo a streaming script?**

*Presenting tomorrow. It's a Python terminal tool on the Claude API that uses a bare `print(text, end="")` and has no timeout settings of its own. What would you fix first?*

Two practices apply directly. First, always flush printed output. Adding `flush=True` makes tokens appear immediately, which is what the audience should see:

```python
with client.messages.stream(
    model="claude-opus-5-6",
    max_tokens=64000,
    messages=[{"role": "user", "content": "Write a haiku about trains"}]
) as stream:
    for text in stream.text_stream:
        print(text, end="", flush=True)
```

Second, set timeouts that are appropriate for your application. The right value depends on what the tool does, so choose it deliberately for this script.